Routine work on Claude Sonnet 5.5 is best run at `high` effort or lower, where self-started follow-up is rare. The extra time and tokens show up at `xhigh` and `max`. With either of those levels, the model can complete the task and then review and verify the result on its own initiative, bring in subagents when the harness offers them, and make related fixes it spotted along the way.